Section 9.4.1, General Approach, of the clinical trial protocol template in the anthropics/healthcare clinical-trial-protocol skill offers points to address as appropriate. For descriptive statistics, it suggests describing how categorical and continuous data will be presented, such as percentages, means with standard deviations, median or range. For inferential tests, it suggests indicating the p-value and confidence intervals for statistical significance (Type I error) and whether the tests are one- or two-tailed.